Members of an organization may still be using an older version of an organization-owned plugin after a newer one has synced from Git. That happens because the update can be held until its content scan is done, a behavior rolling out to organizations gradually. Scripts that assume the latest version is the one in use can thus be wrong. Plugins API integrations should distinguish the newest version from the served version.